**Can Claude Cowork check UI pull requests for design drift on a timer? I'd shut my laptop and let it run.**

It can run on a schedule, which catches drift before merge, when it is cheapest. Ask Claude to set up a scheduled task, or open Scheduled in the sidebar. With a custom `/drift-review` skill saved from an earlier review, you could write:

```
Set up a scheduled task for weekdays at 10am and 4pm: check open PRs labeled "ui" and Design-QA/Sprint-42 for new screens, run /drift-review on each, and draft the drift report as a PR comment or a #design-system post for me to approve.
```

Don't shut the laptop if the task uses a folder on it. The computer must stay on and awake with the Claude desktop app open.